**Q: I upgraded `cma-sandboxes` to `v1beta1` on GKE. Are my existing Claude Managed Agents sandbox objects handled too?**

They need the second migration step. An empty patch stores each Agent Sandbox object as `v1beta1`, across all four types and all namespaces:

```sh
for type in sandboxes.agents.x-k8s.io sandboxclaims.extensions.agents.x-k8s.io sandboxtemplates.extensions.agents.x-k8s.io sandboxwarmpools.extensions.agents.x-k8s.io; do
  kubectl get "$type" -A -o jsonpath='{range .items[*]}{.metadata.namespace} {.metadata.name}{"\n"}{end}' |
    while read -r namespace name; do kubectl -n "$namespace" patch "$type" "$name" --type=merge -p '{}'; done
done
```

Repeat it until every line ends in `patched (no change)`, and fix any object whose patch is refused before continuing. If another application uses Agent Sandbox on the cluster, migrate its objects first. Do this before GKE 1.37.2-gke.1325000 removes `v1alpha1`: afterwards, an object still stored that way cannot be read or deleted, and listing its type across the cluster fails.